Two developers of a garden-planning app disagree over lunch. Their agent downloads seed catalogs from nursery sites and uploads plot sketches to a quote form. One believes everything the agent touches travels to Anthropic. The other believes nothing does, since the browser sits on their own server.

With the browser use tool (`browser_toolset_20260801`), each is partly right. The application runs the browser, so the browser session, the downloaded catalogs and the uploaded sketches stay in the team's environment. Claude works from what the application returns in tool results, though, and those returns do leave: screenshots, page text and tab state are part of the Messages API request content. A screenshot of a catalog page falls in that second group even while the catalog file stays local. Returned content follows the standard retention policy, or a zero data retention (ZDR) arrangement if the organization has one.